There are three routes to a template-based artifact in Claude, such as a doc, deck, or design. The first is to ask for it in any chat. The second is the message box, where selecting "Output" lets you choose a template. The third is to pick one in the Artifacts tab. Whichever route you take, the finished work is saved to Artifacts (claude.ai/artifacts), which lets you view and organize what you have made and begin something new.